**Recognizing a plateau by its intervals**

A plateau in eval hill-climbing is a stretch of consecutive rounds in which the score has not moved outside noise. It can hide behind climbing numbers: point estimates drift upward while their intervals overlap. When `/claude-api hillclimb` shows this pattern for a Claude-powered app, a plateau is more likely than real progress. The next step is to categorize the remaining failures by root cause, with buckets such as artifact gap, grader disagreement and harness or infra, before making another content change.